To tell the Claude API which external key config to delete, a caller places the External Key's ID directly in the URL. That ID is passed as a string and can be no longer than the limit of 2048. In the Delete External Key endpoint, `DELETE /v1/organizations/external_keys/{external_key_id}`, the value goes in the path parameter named `external_key_id`, and the endpoint has no other path parameter.